The GLP-1 case study in the Parameter Fixation Strategy (scientific-problem-selection skill, Anthropic's Bio-Research plugin) reframes a proposal to engineer a T cell that produces GLP-1, glucagon-like peptide-1. One reframing fixes GLP-1 delivery and lets the solution float, meaning it is free to change. The skill then lists better options: peptide engineering for extended half-life, oral peptides, small molecules, or B cells, which offer better protein secretion. It calls the T cell suboptimal because it is not designed for protein secretion, and says this framing is best for a trainee in a metabolism lab who cares about GLP-1.